# Maintainer Notes for a Python Webhook Receiver on Claude Managed Agents

These notes accompany a Flask route that receives Claude Managed Agents webhooks, the notifications sent when a resource goes through a major state change. The route uses the Anthropic Python SDK.

```python
from flask import Flask, request
import anthropic
import standardwebhooks  # pip install "anthropic[webhooks]"

client = anthropic.Anthropic()  # reads ANTHROPIC_WEBHOOK_SIGNING_KEY from env
app = Flask(__name__)


@app.route("/webhook", methods=["POST"])
def webhook():
    try:
        event = client.beta.webhooks.unwrap(
            request.get_data(as_text=True),
            headers=dict(request.headers),
        )
    except standardwebhooks.WebhookVerificationError:
        return "invalid signature", 400

    if event.data.type == "session.status_terminated":
        session = client.beta.sessions.retrieve(event.data.id)
        print(session)

    return "", 204
```

**Beta dependency.** Both SDK calls sit under `client.beta`, and webhooks themselves are in beta. A beta header gives early access: it opens experimental features and new model capabilities ahead of their arrival in the standard Claude API. The value to know for this service is `managed-agents-2026-04-01`, and no other beta header is listed as required for webhooks.

**What the handler does.** `unwrap()` checks the signature and parses the event, raising an error for an invalid signature or a payload older than 5 minutes. Since the event carries a type and an ID without the full object, the handler fetches the session, which is the long-running interaction the event refers to.

**What the handler leaves alone.** Nothing in this code deletes data. Sessions are stateful resources, and a transcript is retained until the developer removes it.

**Data handling status.** Managed Agents, with webhooks counted in, is not eligible for zero data retention (ZDR); self-hosted Managed Agents under Legacy ZDR is the exception. It is also not eligible for HIPAA. Those rules name `/v1/agents`, `/v1/sessions` and `/v1/environments` as their applicable endpoints.